Update Bundle Repositories, the beta Claude API endpoint that replaces a Claude Tag Bundle's GitHub repository lists, requires any entry that a list does not already hold to be available to the organization. Two HTTP 400 error codes concern added entries. `repository_not_available` is returned when the added entry names nothing available to the organization. `repository_renamed` is returned when the added entry is a former name of a repository that is available to the organization.